Should a 1000x700 garden layout be extended with blank strips before upload? A landscape design tool's developer thinks so, and also divides Claude's x values by 1008 to get positions across the plan.

Both steps are mistakes. Claude pads every image itself, adding pixels on the bottom and right until each side is a multiple of 28, so 1000x700 becomes 1008x700. Developers should not add that padding on their own. Because it goes only on those two edges, the top-left origin stays where it was, and pixel coordinates keep pointing at the same content.

Any scaling uses the size before padding. This layout fits the limits of every Claude model, so its coordinates match the 1000x700 file directly. For a larger image that the Claude API downscales, the divisor is the resized width or height, never the padded one.